`CMAScheduledRunsMissed` is a Prometheus alert rule for self-hosted Claude Managed Agents that fires when a scheduled run starts no session. It ships in `monitoring/prometheus-alerts.yaml` in your release's archive. Before loading the rule, send your server's metrics to Prometheus. Once the alert fires, look for `deployment_id` in the server's log to learn which scheduled deployment (the object that runs an agent at set times) is affected.